Burndown rates for Priority Tier, the legacy Claude API tier limited to existing capacity commitments, reflect the relative pricing of each token type. The baseline is 1 token of capacity per input or output token. Cache reads and cache writes are exceptions, and so is US-only inference (`inference_geo: "us"`) on Claude 4.6 and later models: it is priced at 1.1x, so each input or output token draws down 1.1 tokens.